A developer who wants Claude to operate a desktop by itself needs two things in place: a way for Claude to view the screen and a way for it to click and type. Screenshots cover the first need, while mouse and keyboard control cover the second. On the Claude API, both come from a single feature, the computer use tool, which is built for autonomous desktop interaction.